The Anthropic Console prompt improver, which uses Claude to refine existing prompts, was evaluated by Anthropic on a summarization task involving ten Wikipedia articles. The instruction was to write summaries within a specific word count range. Anthropic reported on October 14, 2024 that, after the prompt was run through the prompt improver, Claude's adherence to that instruction was 100%. Anthropic attributed this result to Claude without naming a model version.